**Agent memory should be an append-only log of everything, right?**

*That's how I've always built it: never edit, never delete, write it all down. Same for Claude Fable 5?*

No. The recommended memory prompt for Claude Fable 5 asks for curated notes. Each lesson gets its own file, topped by a one-line summary. Both corrections and approaches that were confirmed to work are kept, along with why they mattered. Anything the repo or chat history already holds is skipped, existing notes are revised rather than duplicated, and wrong notes are removed.

```text
Store one lesson per file with a one-line summary at the top. Record corrections and confirmed approaches alike, including why they mattered. Don't save what the repo or chat history already records; update an existing note rather than creating a duplicate; delete notes that turn out to be wrong.
```